To insert a saved prompt into a Claude Code conversation through a command of their own, users gained a file-based method on April 2, 2025. They wrote a Markdown file and placed it in a `.claude/commands/` directory, where Claude Code picked it up and offered it as a command. Version 0.2.31 shipped this feature under the name custom slash commands.